# Questions administrators ask about identifying Claude Code plugins

**Which OpenTelemetry event links a skill to its plugin?**
Use `claude_code.skill_activated`. It shows which skills activate, and for plugin skills it names the owner through `plugin.name` and `marketplace.name`.

**Why are those attributes missing for some skills?**
Claude Code omits them by default when the plugin is neither built in nor from an official-tier marketplace. A plugin published in the organization's own marketplace is treated this way.

**How do we get the real names?**
Set the environment variable `OTEL_LOG_TOOL_DETAILS` to `1` on the machines that export telemetry. One convenient place is the `env` block in the same managed settings that configure the OpenTelemetry exporter. With it set, `plugin_loaded`, `plugin_installed`, and `skill_activated` carry real names.

**Can we tell plugins apart without setting that variable?**
On one event, yes. `plugin_loaded`, which fires for each enabled plugin at session start, includes `plugin_id_hash`. The hash identifies each plugin by default even while names are redacted, which is enough to count distinct third-party plugins.

**We have no exporter. What credentials does the alternative need?**
Organizations on the Enterprise plan can query the Analytics API, which is served from Anthropic's records:

```text
GET /v1/organizations/analytics/plugins
```

The request must be authenticated with an API key that has the `read:analytics` scope.

**Who issues that key?**
A Primary Owner creates it.